An IT technician at a retail chain inherits an app registration at the company's identity provider. Its return address was entered with the word `localhost` rather than a numeric address, and he would prefer not to change the registration.

Claude Desktop on 3P with Google Cloud's Agent Platform (formerly Vertex AI) can match it. The `inferenceVertexWorkforceOidc` object (since version 1.10628.0), which describes the identity provider for Workforce Identity sign-in, has a `redirectHost` attribute with two possible values: `127.0.0.1` and `localhost`. He uses `localhost` because the registered redirect URI specifies it, which is the only case for choosing that value. The redirect URI then has this form:

```
http://localhost:<port>/callback
```

If the identity provider requires an exact port match, he also sets `redirectPort` to the registered port.